November 2026 is the last date in the Zoom Phone deprecation timeline kept by the Zoom plugin, a partner-built Claude plugin in the anthropics/knowledge-work-plugins repository. According to the plugin's notes, which extract the timeline from the docs, that month is the deprecation date for two legacy array fields. One is the `call_log` array and the other is the `call_path` array.